Saved turns in a home renovation estimator sometimes held reasoning from two different models, along with a block type its developer had never seen: `connector_text`. The question was what to replay when the homeowner wrote again.

Those turns came from server-side fallback, the beta (`server-side-fallback-2026-07-01`) on the Claude API and Claude Models on Google Cloud (Anthropic managed) that hands a refused request to another model. After a refusal partway through a stream, the first model's blocks sit before the `fallback` block that marks the switch. On the next turn, omit `thinking`, `redacted_thinking` and `connector_text` blocks that come before the last `fallback` block. A `connector_text` block holds the text that some responses have between tool calls. Blocks after the marker all stay.

In Python, for a turn containing a `fallback` block:

```python
DROP = {"thinking", "redacted_thinking", "connector_text"}
last = max(i for i, b in enumerate(content) if b["type"] == "fallback")
kept = [b for i, b in enumerate(content) if i >= last or b["type"] not in DROP]
```